"What about tomorrow?" is the question that defeats Kenji's travel-desk chatbot, because his script sends each message with no history. It also hits API errors when the model asks for two cities' forecasts at once and the script replies with only one result.

Both problems are handled in the Python client from the Model Context Protocol (MCP) "Build an MCP client" tutorial (Python MCP SDK 2.4.0 or higher, model `claude-haiku-5-5`). It keeps the conversation in `self.messages` between queries, so follow-up questions work. Within a turn it runs every requested tool call first, then answers them all in one message:

```python
self.messages.append({"role": "assistant", "content": response.content})
self.messages.append({"role": "user", "content": tool_results})
```

The Messages API rejects a conversation in which the assistant's `tool_use` blocks and the answering user message do not line up.